**So the switch to the Claude Agent SDK alone took OffDeal's eval score from 25% all the way to 85%?**

Not on its own. Ori Eldarov, CEO and founder of the investment bank OffDeal, said that just switching to the Claude Agent SDK moved the firm's internal eval score from 25% to 60%. He called it "a massive climb just from switching a few lines of code." According to Anthropic's OffDeal case study, the later rise to 85% came from improvements to MCP design and prompting. The eval is an internal benchmark that scores the accuracy of Archie, OffDeal's agent, on complex, multi-part M&A queries over real production data. Eldarov noted that 60% is a composite score across qualitative and quantitative rubrics, not a simple pass/fail rate.